A developer named Ilse has finished a fix. She wants to mark the task as hers, shift its card along, leave a note for a colleague and put the change up for review, and she asks whether a Claude plugin can do more than show her the board.

For the no-cows board, the No Cows plugin can. Its entry in the Claude plugin marketplace lists six board management actions: claim, move, comment, label, propose and open a PR (pull request). Ilse's four steps line up with claim, move, comment and open a PR, while label and propose complete the list. These actions go through the no-cows MCP connector, and the listing warns that some of the plugin's tools post, publish, close, delete or change access on the board and in Forgejo.